# Troubleshooting: a Claude scheduled task left something out

**Symptom:** a scheduled task, meaning a recurring job that Claude runs for you on a paid plan, finished with a web page or a connected app's data missing from the result.

**A web page wasn't fetched.** Check whether the task's approval mode is Manual (**Manually approve** if your message box shows **Chat** and **Cowork**). A scheduled run in Manual has three ways to reach a page: the address is written in the task's instructions, it comes from a search, or it comes from an earlier fetch. Any other address can't be fetched. The changelog noted this limit on October 27. Add the address to the instructions to fix it. A site that shows a CAPTCHA is a separate cause, since the task may wait for your answer or finish without that site.

**A connector tool wasn't available.** Think back to the conversation where you created the task. A cloud task made from a conversation gets your account's connectors, minus whichever tools you had turned off in that conversation.

**A tool was skipped even though it was turned on.** The connector may mark it as a tool that needs a person. Scheduled tasks carry on without such tools, as the October 22 changelog reported. Also check whether you set the tool to **Always ask** or your organization requires approval for it, because either one may make the task wait or finish without the tool.

**Cowork itself isn't accessible.** On Team and Enterprise plans, access to Cowork is in the hands of admins, so take this one to an admin.